**Q: I fixed the role permissions after an `s3_access_denied_error` in my Claude Managed Agents session on Amazon Bedrock. Should I replay my earlier messages so the agent picks them up again?**

Don't replay them. The session keeps every message it already accepted. With the cause fixed, send one new message, and the session tries its S3 mounts and copies again.

In this beta API, the error's `retry_status`, which tells the client what to do next, is always `exhausted`. If a turn was running, the error can end it with the stop reason `retries_exhausted`. If the session was already idle, its existing stop reason stays in place and no `session.status_idle` event follows, so don't make your client wait for one.